An empty "second opinion" column puzzled the developer of a podcast show-notes generator. Her Claude Managed Agents (beta) agent runs on `claude-sonnet-5-6` with `claude-opus-5-6` as its advisor, the model that the session's primary thread can consult mid-turn. Each piece of advice reached her client as:

```json
[{"type": "redacted"}]
```

Nothing is broken. The advisor model's policy decides whether a client can read advice, mirroring the result variants of the Messages API advisor tool. Plaintext models deliver readable text. Redacted models such as Claude Opus 5.6 deliver that placeholder on every client surface, while the agent reads the full advice server-side.

A plaintext advisor such as `claude-opus-4-8` is valid only for agents on `claude-opus-4-8` or below. Agents on Claude Opus 5 and later, Claude Sonnet 5.5 and later, Claude Fable 5.2 or 5.1, or Claude Mythos 5.2 or 5.1 pair only with redacted advisors.